**The `to` field of a `fallback` block**

`to` is a `BetaFallbackInfo` object on the `fallback` content block (`BetaFallbackBlock`), which the Claude API's beta Messages API places where one model's output gives way to the next. The field names the fallback model that produces the content coming after the block. Its `model` value is always the canonical id. This differs from the sibling `from` field, which can echo an alias when the requested model is the one that declined.